**Four admins, four ways into the Verification Portal**

Anthropic's Platform Zero Data Retention terms apply to companies that offer zero data retention (ZDR) to their own customers. The terms sit under **Programs** in the Verification Portal, and accepting them is the job of an admin of the organization that creates the company's user profiles. The way in depends on where that organization lives, as four imagined admins show.

**Marta's organization is on the Claude API.** She signs in at https://portal.anthropic.com/programs/platform-terms and selects the organization. She first confirmed that her company doesn't use Amazon Bedrock, because a platform that does starts in AWS instead.

**Tunde's organization is on Claude Platform on AWS.** He signs in to the Claude Console from AWS with the **Admin** role. From there he goes to the Grants or Programs page at https://platform.claude.com/settings/grants and clicks **Open Verification Portal**.

**Hana's organization is on Claude Models on Google Cloud (Anthropic managed).** She opens the Claude Console from Google Cloud, visits the Grants or Programs page, and uses the same **Open Verification Portal** button.

**Luis works with Claude Models on Google Cloud (Google managed).** The portal shows him no terms. He may need to link a project for **Customer use** first, so he asks his Anthropic account team which project that should be and waits for the answer.

Reaching the portal doesn't mean it is time to accept. An early acceptance can give ZDR to customers who aren't eligible, so each admin first reads Anthropic's guidance on separating eligible traffic from other traffic. An admin whose company offers ZDR from more than one organization makes sure that the traffic is separated in all of them before accepting.